**`transcripts_storage` has to be detached too**

`inference_data_privacy.transcripts_storage` is one of two fields on a Claude workspace that can name a customer-owned Amazon S3 bucket under Enterprise Frontier Safeguards (EFS, beta). Its sibling is `inference_data_privacy.safeguards_storage`. An Admin API detach sets whichever of them names the bucket to type `internal`, and a single request may carry both. This Python example also enables Anthropic Human Review, since Anthropic might refuse a detach that leaves it off. The change takes effect after a delay, just as an attach does.

```python
client = anthropic.Anthropic()

client.beta.organization.workspaces.update(
    "wrkspc_01JwQvzr7rXLA5AGx3HKfFUJ",
    inference_data_privacy={
        "safeguards_storage": {"type": "internal"},
        "transcripts_storage": {"type": "internal"},
        "human_review": {"type": "enabled"},
    },
    betas=["efs-2026-10-01"],
)
```